**Claude Fable and Claude Mythos IDs on Google Cloud (Google managed)**

Claude Fable has three model IDs on Claude Models on Google Cloud (Google managed): `claude-fable-5-2` for Claude Fable 5.2, `claude-fable-5-1` for Claude Fable 5.1 and `claude-fable-5` for Claude Fable 5. Claude Mythos has matching versions, identified as `claude-mythos-5-2`, `claude-mythos-5-1` and `claude-mythos-5`, and all three have limited availability. Claude Mythos Preview is a research preview that this offering makes available to invited customers, and Project Glasswing (anthropic.com/glasswing) has more information on it.